# Header, path, or neither: how a request names its workspace on Claude Platform on AWS

A workspace is the unit that inference and resource requests target on Claude Platform on AWS, and it is also the primary IAM resource. Its ID is `wrkspc_` followed by an alphanumeric identifier. Where that ID belongs depends on the call.

| Call | Where the workspace ID goes |
| --- | --- |
| Inference or resource request | `anthropic-workspace-id` header |
| Admin API: get, update, or archive a workspace | URL path |
| Admin API: create or list workspaces | Nowhere, because these act on the organization |

None of the Admin API workspace endpoints require the header.

IAM policies name the workspace by ARN when they grant or deny access to it, and the ARN's resource segment repeats the header's value:

```text
anthropic-workspace-id: wrkspc_01AbCdEf23GhIj
arn:aws:aws-external-anthropic:us-west-2:123456789012:workspace/wrkspc_01AbCdEf23GhIj
```

The region in that ARN reflects a binding. Each workspace belongs to a single AWS region, namely the region of the endpoint that was called to create it. The workspace above answers only through the `us-west-2` endpoint. Because usage, quotas, cost, files, batches, and Skills are all totaled by workspace, the Claude Console can present them region by region. The binding does not decide where model inference runs. That is set with the `inference_geo` parameter on Claude 4.6 and later models, or with a workspace default.

The Admin API is one of three routes for creating additional workspaces, renaming one, or archiving one. The others are the **Workspaces** page in the AWS Console and the **Workspaces** page in the Claude Console, where these actions call for the Admin role.